**Handover questions for the new operator of a Claude Enterprise MCP tunnel**

An engineer who inherits an MCP tunnel in Claude Enterprise takes over the tunnel stack: the tunnel client (`tunnel-client`), the setup component (`setup`) and the stack's proxy (`mcp-proxy`), deployed with Helm on Kubernetes or with Docker Compose on a Linux host. These questions are worth putting to the previous operator.

**Which release is running?** Ask for the version and the digests. Tunnel stack releases are listed with both, so the answer can be matched against the list.

**What was configured?** Request the proxy settings and any chart values in use, since the stack's configuration includes both. Also ask which MCP servers the routes point to, because `mcp-proxy` connects to them at runtime on whatever port and protocol the routes specify.

**Are the domain and ID right?** Setup stores these values. Should either one turn out to be wrong, you can correct what setup stored, even though setup has already run.

**Is there a CA that nothing uses?** A CA is a certificate authority. Revoking an unused one counts as a setup repair for the tunnel, as does running setup another time.

**Can setup still reach Anthropic?** Every run with a setup token, a later CA replacement included, needs outbound 443 TCP to `api.anthropic.com`.

**Does a Claude IP allowlist apply?** When the organization has one, an Owner or Primary Owner must add the egress address of each cluster, host, or forward proxy. A tunnel client whose address is missing logs `HTTP 403 Forbidden`. For a client that is already connected, a change to the allowlist applies at its next connection, which comes within 24 hours.